A backend engineer named Tomás wants the Claude API to hold his tutoring app's conversation on the server so that he can stop uploading old turns. He has added a `thread` object to his Python requests and wonders what else turns the capability on.

The feature is message threads, and it is in beta. It is enabled with the beta flag `message-threads-2026-08-12`. The Claude Cookbook's latency optimization notebook, written for the `anthropic` Python package 2.2.0 or later, passes that flag in `betas` on every threaded Messages request: the call that creates the thread, each call that continues it, and any retry that starts a replacement thread.

```python
THREADS = "message-threads-2026-08-12"
m, marks = timed_stream(betas=[THREADS], **request)
```

Here `timed_stream` is the notebook's own helper that streams a request and times it, and `request` holds Tomás's parameters, including the `thread` object.